A developer is building a recipe-costing app in which an agent looks up several ingredient prices. Her TypeScript client reads the agent's events and quits the first time the agent seems to rest, so some reports come back half finished.

The app runs on Claude Managed Agents, through the beta `client.beta.sessions` API. Its loop exits on any `session.status_idle` event, and that event alone does not show that the turn is over. A session goes idle transiently: between parallel tool executions, while it waits for a `user.tool_confirmation` (the client's allow or deny decision on a tool call), or while it awaits a `user.custom_tool_result` (the output of a tool that the client runs).

She should read `event.stop_reason.type` on each idle event. With `requires_action`, the client handles the request and keeps reading. It exits on any other stop reason, or on `session.status_terminated`.